**Test plan: refusal detection for a service that uses two Claude APIs**

*System under test.* A Python service on the Claude API streams chat replies through the Messages API and follows long tasks through Managed Agents, where streaming refusals are in beta. A refusal occurs when a safety classifier stops a response for a possible policy violation. Each API signals it differently, so the service has two detectors, and both take an event that has been parsed from JSON into a dictionary.

```python
def message_refused(message_delta: dict) -> bool:
    return message_delta["delta"]["stop_reason"] == "refusal"

def turn_refused(status_idle: dict) -> bool:
    reason = status_idle.get("stop_reason") or {}
    details = status_idle.get("stop_details") or {}
    return reason.get("type") == "refusal" or details.get("type") == "refusal"
```

*Messages API cases*

1. Feed a `message_delta` event whose `stop_reason` is `"refusal"`. Expect `True`, and expect the logger to read `category` and `explanation` from the `stop_details` object on that same event.
2. Repeat with `category` and `explanation` set to `null`. Expect the service's own notice to appear.
3. End the fixture with `message_stop` and no error event, which is how a refused stream closes.

*Managed Agents cases*

A refused turn ends and leaves the session idle, so these fixtures are `session.status_idle` events.

4. Set only `stop_details.type` to `"refusal"`. Expect `True`.
5. Set `stop_reason.type` to `"refusal"` and `stop_details` to `null`. Expect `True`. This case catches code that returns early on missing details: `null` is what every turn that wasn't refused carries, yet a refused turn may carry it too.
6. Use a turn that wasn't refused, with `stop_details` as `null`. Expect `False` and no exception from reading a field of `None`.

Cases 4 and 5 together verify that either field is sufficient to mark the turn as refused.